**Controlling a web browser from Claude Code in natural language**

A developer working in Claude Code may need to move through a website, pull data from its pages, or automate some other task on the web. Browser automation driven by natural language covers these jobs: the person states what should happen in the browser, in everyday words. The Claude marketplace lists a plugin that brings this ability to Claude Code, and its name is Stagehand.